**Q: What determines whether a Claude Code desktop notification shows actual conversation text or just a stock message?**

The Boolean key `showNotificationPreviews` decides this for desktop notifications from your terminal. It requires Claude Code v2.1.348 or later and has two behaviors:

- `true` (the default): a notification can show the session's name and the start of Claude's reply or question.
- `false`: a notification carries a generic message, such as `Claude is waiting for your input`.

Previews are rolling out gradually. Once the rollout reaches you, `/config` lists a row named **Show previews in local notifications**. The key is a global config setting, so it belongs in `~/.claude.json`, and Claude Code ignores it if you put it in `settings.json`.